Switching filters halfway through a listing in the Claude Enterprise Spend Limits API means going back to page one. If `status[]`, `actor_ids[]`, `user_ids[]` or `period[]` changes while an earlier cursor is still sent, the response is a 400 with the message "cursor does not match current query parameters". With the filters held steady, `GET /v1/organizations/spend_limit_increase_requests` and `GET /v1/organizations/spend_limits/effective` deliver at most `limit` rows per call until the cursor comes back `null`. That opaque cursor is `next_page`, and it is passed back untouched as `page`.